**Telling an MCP server that the client can list filesystem locations**

Every request from a Model Context Protocol (MCP) client that is able to share filesystem locations with servers has to say so in its metadata under protocol version `2026-07-28`; this is a MUST-level requirement, repeated per request. The declaration goes inside `_meta`, under the key `io.modelcontextprotocol/clientCapabilities`:

```json
{
  "_meta": {
    "io.modelcontextprotocol/clientCapabilities": {
      "roots": {}
    }
  }
}
```

The entry shown is the `roots` capability, which belongs to the Roots feature that the same protocol version deprecates.